The founder of a translation service for online shops is scripting a walkthrough video in which a merchant agrees to pay for its own Claude usage. His draft says, "Accept the suggested monthly amount or type something like $49.99." Both halves are wrong for Linked billing, which is in beta as part of Claude Platform OAuth. On the approval page's **Set a monthly spend limit** screen, the amount field begins blank, and it takes whole US dollars. The amount entered becomes the app's spend cap, the limit on what the app can bill that merchant each month. The merchant has two choices: type a figure such as 50, or click **Continue without a limit** and then confirm. The script should show one of those two paths.